**Our gateway's IAM role already has Bedrock permissions, so it should work for Claude Platform on AWS too, shouldn't it?**

A role scoped to Amazon Bedrock doesn't authorize Claude Platform on AWS. The platform runs in a separate AWS account from Bedrock, and its SigV4 requests (AWS request signing) are signed for its own service name, `aws-external-anthropic`.

This matters if you give the Claude apps gateway's `anthropicAws` upstream an empty `auth: {}` block. That uses the same AWS SDK default credential chain as a Bedrock upstream, but a Bedrock-scoped role found through it still isn't authorized. The upstream's other auth mode is an API key for the platform in `auth.api_key`. The `anthropicAws` provider requires Claude Code v2.1.198 or later.